Mei, a data engineer, attaches an explanation to each verdict her command-checking script gives. Some of the explanations reach Claude, some appear on her screen, and others seem to vanish.

Her script is a Claude Code `PreToolUse` hook, and the audience for `permissionDecisionReason` depends on the `permissionDecision` beside it. With `"deny"`, Claude is shown the reason. With `"ask"`, the reason can be shown to the user in the permission prompt; when Claude Code denies the call in a non-interactive `-p` run where no one can answer that prompt, Claude reads it instead. With `"allow"` and `"defer"`, the text is written to the debug log only, which accounts for the vanishing ones.

```json
{
  "hookSpecificOutput": {
    "hookEventName": "PreToolUse",
    "permissionDecision": "deny",
    "permissionDecisionReason": "Use the staging database instead"
  }
}
```

Here Claude receives the message, so Mei should word denial reasons for Claude and `"ask"` reasons for either reader.